At quarter-end, a fund controller must review what portfolio companies are worth and check investor statements before they go out. Anthropic's anthropics/financial-services repository has two Claude Managed Agent templates in its private-equity vertical for these jobs.

`valuation-reviewer` ingests GP (general partner) packages, runs valuation and stages LP (limited partner) reporting. Its leaf workers, the subagents it calls, are package-reader, valuation-runner and publisher; only publisher has the `Write` tool.

`statement-auditor` audits LP statements before distribution. Its workers are statement-reader, reconciler and flagger; only flagger has `Write`.

She directs each with a steering event, an instruction sent to its session. The first below is for `valuation-reviewer`, the second for `statement-auditor` (NAV is net asset value):

```
Review portco valuations for fund <X> as of <date>
Tie out statement batch <id> against <fund> NAV pack
```